Getting the customer's answer back today is the stated metric, and a short, clear note is what achieves it, whereas a bulleted list of field names is just a to-do list for the estimator. Open questions are therefore written as sendable text, sequenced the way a person would raise them and complete enough to be answered without reopening the file. Claude receives this instruction from the customer-inquiry-intake skill of Anthropic's Claude for Manufacturing plugin.